**Opening lines of `<investigate_before_answering>`**

`<investigate_before_answering>` names the XML-style tag that wraps Anthropic's sample prompt against hallucinations in agentic coding with current Claude models, including Claude 4.6 and later and Claude Haiku 4.5. Its first two sentences set the core rule:

```text
Never speculate about code you have not opened. If the user references a specific file,
you MUST read the file before answering.
```

The next instruction widens the duty beyond files the user names: Claude is to investigate and read whatever files are relevant before it responds to any question about the codebase.